**Exact spelling of `prefix_mismatch_behavior`**

`prefix_mismatch_behavior` sits under `thinking.block_binding` in a Claude API request and governs failures of the preserved-thinking prefix check, which tests whether history before a replayed `thinking` block is unchanged. It takes `"error"` or `"drop_block"` and goes with the `thinking-binding-controls-2026-08-01` beta. `block_binding.prefix_mismatch_behavior` is the only documented name, so production code should use that spelling exactly. The fragment below omits other `thinking` fields:

```json
"thinking": {
  "block_binding": {"prefix_mismatch_behavior": "error"}
}
```